**Q: We created our organization last week, and our Claude API limits are lower than the standard published numbers. Did something break during signup?**

Probably nothing is broken. New organizations, and organizations with only limited usage history, may start in the Evaluation tier. A usage tier is the level that defines an organization's limits, and the Evaluation tier's limits sit below the standard published ones while account history is being established.

Anthropic uses these lower starting limits as part of preventing fraud and abuse. They increase automatically as your organization builds usage history, so the rise comes with continued use of the API. You can confirm your tier and current limits on the Rate limits page of the Claude Console, at `platform.claude.com/spending/rate-limits`.